**`metadata` on Update a Vault**

The `metadata` body parameter of the Claude API's Update a Vault endpoint (`POST /v1/vaults/{vault_id}`, Managed Agents beta) is an optional map or null that is applied as a patch. A key set to a string is upserted, meaning that it is added or overwritten. A key set to null is deleted. Any key that the request omits is preserved. This body upserts `environment` on the vault, a credential store for agents, and leaves the other keys intact:

```json
{"metadata": {"environment": "production"}}
```